**Do tool-argument chunks split on word or key boundaries?**

*Experienced with SSE, new to Claude. Can I count on each argument chunk of a streamed tool call ending at a clean boundary?*

Count on no such thing. A `partial_json` fragment in an `input_json_delta` event is a slice of a string, is not valid JSON alone, may be empty, and may cut a word. These six values came from an example `get_weather` call by `claude-opus-5`:

```text
""
"{\"location\":"
" \"San"
" Francisc"
"o,"
" CA\"}"
```

Joined in order, they form `{"location": "San Francisco, CA"}`. Accumulate the strings and parse after `content_block_stop`. For earlier access, use a partial JSON parser such as Pydantic's, or the streaming helpers in the Anthropic Python and TypeScript SDKs, which expose the parsed `input` incrementally.